A user message that arrives after Claude has ended its turn, while an async tool call on the Claude Messages API is still running, is handled according to whether a result is ready. With nothing ready, the application sends the message as usual and the call remains running. With a result ready, its `tool_result` block goes first in the same message:

```json
{
  "role": "user",
  "content": [
    {"type": "tool_result", "tool_use_id": "toolu_01", "content": "Job 12 has finished."},
    {"type": "text", "text": "How did the job go?"}
  ]
}
```

Claude Haiku 5.5 is an exception: there the result should go in its own request.